**`"action": "cancel"` from an `ElicitationResult` hook**

In Claude Code, an `ElicitationResult` hook that returns `"action": "cancel"` cancels the elicitation, meaning the MCP server's request for user input, and the server receives `cancel`. This action is not the one for holding back what the user typed. A hook whose goal is to withhold the submitted values should return `"decline"`.

```json
{
  "hookSpecificOutput": {
    "hookEventName": "ElicitationResult",
    "action": "cancel"
  }
}
```